**Two tools, one of them fails the SDK's schema check. Must I switch validation off for the whole request?**

*Anthropic Java SDK, beta messages. I'd like to keep the early error for the well-behaved tool.*

The switch works per tool, so you can keep the check where you want it. `addTool()` on the beta `MessageCreateParams` builder derives a JSON schema from your class and, by default, validates it locally. Passing `JsonSchemaLocalValidation.NO` as a second argument skips that step for that one class:

```java
import com.anthropic.core.JsonSchemaLocalValidation;
import com.anthropic.models.beta.messages.MessageCreateParams;
import com.anthropic.models.messages.Model;

MessageCreateParams.Builder builder = MessageCreateParams.builder()
    .model(Model.CLAUDE_OPUS_5_6)
    .maxTokens(2048)
    .addTool(LookupOrder.class)
    .addTool(GetWeather.class, JsonSchemaLocalValidation.NO)
    .addUserMessage("What's the temperature in New York?");
```

Here `LookupOrder` is still validated on your side and `GetWeather` is not. The flag doesn't exempt the schema from checking altogether: it leaves the check of `GetWeather`'s schema to the Claude API.